The head of a research group at a materials company wants his team to use a Claude model that the company has switched off for everyone. He asks the Claude Enterprise administrator to make an exception through his team's custom role.

That exception isn't possible. Claude Enterprise sets model access and effort limits at two levels, organization and custom role, and the organization setting is the ceiling. A custom role can't grant a model that's disabled for the organization. It also can't allow an effort level (the computation applied per response) above the organization's cap for that model. The model has to be enabled for the organization before the role can grant it.

When the feature first becomes available, every model is enabled at its highest effort level at both levels, so members notice no change until an administrator adjusts the settings.